**Reaching the plugin cap with fewer than 1,000 listed**

A marketplace can be full even though the Plugins API shows fewer than 1,000 plugins in it. Plugins that the API leaves out of its listings still count toward the total. For Claude Enterprise organizations, this is the limit on plugins in one marketplace, set at 1,000 and open to being raised by Anthropic.